**Why a Claude API request can get a 429 while under rate limits**

An organization that is below its Claude API rate limits may still see a request fail with a 429 `rate_limit_error` if its traffic has just jumped sharply. According to Anthropic's changelog, a second control exists apart from rate limits, and it restricts how quickly token usage on a model can increase. This separate control, announced as rolling out to organizations, is called a ramp limit.